A backend developer at a furniture retailer, Marek, has been asked to pull the company's Klaviyo data into an internal dashboard. The dashboard only displays numbers and never changes anything. He has a draft design and would like it checked before he builds.

The Klaviyo Skills – Automations.app plugin, listed in the Claude plugin marketplace, includes `klaviyo-api-readonly`. The listing says this skill designs or reviews authorized read-only Klaviyo data access, so it fits both a blank page and an existing draft like Marek's. It works with four things: current API revisions (versions of the interface), minimal scopes (only the permissions needed), cursor pagination (fetching results page by page with a marker), and rate limits (caps on request frequency). Its stated scope is access that is authorized and that only reads.

Marek selects "Add to Claude" on the plugin's listing to get the skill for his review.